**How to keep a tracker current in Claude Sheets**

Claude Sheets, part of Claude's Artifacts feature, turns a chat request into a spreadsheet that a person, their team and Claude edit together. These steps use capabilities that Anthropic described when the product became generally available.

1. **Ask for the sheet.** In any chat, request a tracker from Claude. Budgets and financial models can be requested the same way. Claude returns a working spreadsheet with tabs and formulas. Anthropic illustrated the release with a recruiting tracker that has stage dropdowns, people chips and a stacked bar chart.
2. **Fill a tab from a connector.** This is the feature called connected sheets, and it populates a tab with data from a connector.
3. **Refresh instead of re-exporting.** When the tab needs newer data, one click refreshes it, so the data does not have to be exported a second time.
4. **Organize the contents.** General availability brought pivot tables and filter views to Claude Sheets, along with more functions. It also added room for larger sheets, which matters as a tracker grows.
5. **Use the data from Claude Data.** Announced alongside general availability, Claude Data is able to read data held in Claude Sheets.
6. **Keep editing.** Teammates can continue to change the sheet, and so can Claude.